No HIPAA eligibility, and no zero data retention (ZDR) eligibility other than for self-hosted Managed Agents under Legacy ZDR: these are the data handling terms attached to agent memory in Claude Managed Agents, which is delivered through memory stores in beta. To see where the terms apply, look at the request path. The applicable endpoints are `/v1/agents`, `/v1/sessions` and `/v1/environments`.